A file Word cannot open is worse than no file. On that ground, a skill never assembles a document's XML by hand and never installs a package to produce one; lacking a writer, it skips the file and reports this in a single line, such as "No Word copy this session: no Word writer available." The permitted writers are the session's Word or Excel skill, both present in Cowork, or failing that an already installed `python-docx` or `openpyxl`. The instruction appears in Claude for Manufacturing's `shared/replies.md`.